The AI Integration guide of the Zoom plugin for Claude, in Anthropic's knowledge-work-plugins repository, pairs five AI use cases with an input and an output. Transcription takes an audio stream and produces real-time text. Sentiment takes audio or a transcript and produces mood indicators. Summarization turns a transcript into a meeting summary, and action items turn a transcript into a task list. Translation accepts audio or a transcript and yields multi-language output.